Mei's progress board for a legal-research agent sometimes marks a job complete while it is visibly still working. She keys every card on the task's ID, and the glitch appears after Claude picks a helper agent back up.

In the TypeScript Agent SDK, a background task can run more than once under the same `task_id`, for example when Claude resumes a subagent. Each run has its own `run_id`. When a run's notification reaches the session as a user message, that message's `task-notification` origin holds the same value in `runId`.

Timing explains the glitch: a notification can arrive after the task's next run has started, and it still carries the earlier run's ID. To tell which run a turn belongs to, Mei should compare `runId`, not `task_id`, and close only the card for the matching run. This requires TypeScript Agent SDK v0.3.292 or later.